**Turns where the model thinks for a long time are failing through our Claude apps gateway. The upstream isn't `provider: anthropic`. Our proxy logs a request or two lasting roughly 12.5 minutes each, then a string of `504` errors. What's cutting them off?**

Claude Code is ending the stream. On upstreams other than `provider: anthropic`, that pattern (one or two requests open about 12.5 minutes apiece, followed by a run of `504` errors at the proxy in front of the gateway) means the stream delivered its first response event and afterward carried nothing but keepalive pings during the thinking pause.

Raise `CLAUDE_STREAM_IDLE_TIMEOUT_MS` for your developers. An upstream with `provider: anthropic` shows a different signature, with requests open about 20 minutes.